**Q: New to this. The plugin I want to list in my Claude Code marketplace has its own GitHub repo. What do I put in the entry, and can I lock it to a release?**

Use a `github` plugin source in `marketplace.json`. The `repo` field takes `owner/repo` form, and `ref` and `sha` are optional:

```json
{
  "name": "formatter",
  "source": {
    "source": "github",
    "repo": "your-org/formatter",
    "ref": "v2.0.0",
    "sha": "a1b2c3d4e5f6a7b8c9d0e1f2a3b4c5d6e7f8a9b0"
  }
}
```

To lock the plugin to a release, set `ref` to a branch or tag; it defaults to the repository's default branch. For an exact commit, set `sha` to a full 40-character lowercase commit SHA. When both are present, Claude Code checks out `sha`.